An MCP host that enumerates a server's Agent Skills receives more than a short preview of each one. Every item it gets back holds the unaltered `frontmatter` together with the whole `resources` set, digests included, so no further request is required to finish describing that skill. This deliberate full-manifest design applies to the entries returned by `skills/list`, the enumeration method of the Model Context Protocol Skills Extension, SEP-2640, created 2026-04-23.